**I normally attach an `Idempotency-Key` and resend failed POSTs freely. Does that work for plugin uploads?**

It doesn't, because no Plugins API endpoint accepts an `Idempotency-Key`. Repeating an upload to Create a plugin or Create a version can store the same files twice. You can't tidy up afterward either, since a single version cannot be deleted.

Before resending a failed upload, work out whether the first attempt was stored. The response is your first clue, and ambiguous cases need lookups such as getting the plugin or listing its versions. Those lookups are reads, so plan the key's scopes accordingly: it needs a read scope in addition to `write:plugins`.